**UserPromptSubmit hook in Claude Code**

UserPromptSubmit is a Claude Code hook event that fires when the user submits a prompt, before Claude processes it. Anything the hook's script writes to stdout is added to Claude's context along with the prompt. In this configuration, Claude receives a sprint context file with every prompt:

```json
{
  "hooks": {
    "UserPromptSubmit": [
      {
        "hooks": [
          {
            "type": "command",
            "command": "cat ./current-sprint-context.md"
          }
        ]
      }
    ]
  }
}
```

The hook is used to inject sprint context or project priorities, validate prompts, block certain requests based on content, and add dynamic context such as recent error logs or test results.